**Thinking blocks: unmarkable, cacheable, counted**

A thinking block holds the reasoning that Claude returns when thinking is enabled on the Claude API. Three prompt caching rules cover it. It cannot carry `cache_control`, the field that marks content for caching. It still gets cached as part of the request content when it is passed back in a later call with tool results, and this happens even without explicit markers. When read from cache, it counts as input tokens in the usage metrics, so it belongs in cost calculations and token budgets.